Priya, a backend developer at an insurance firm, runs Claude Managed Agents on Amazon Bedrock. She has been copying each session ID into a spreadsheet so she can see later what exists. The beta Claude API makes that spreadsheet unnecessary: List Sessions for Amazon Bedrock, `GET /anthropic/v1/sessions`, returns the sessions directly. It accepts two optional headers, `anthropic-version` and `anthropic-beta`. Her request, signed with AWS credentials, looks like this:

```bash
curl https://bedrock.$AWS_REGION.amazonaws.com/anthropic/v1/sessions \
    -H 'anthropic-version: 2026-10-21' \
    -H 'anthropic-beta: managed-agents-2026-04-01' \
    --aws-sigv4 "aws:amz:$AWS_REGION:bedrock" \
    --user "$AWS_ACCESS_KEY_ID:$AWS_SECRET_ACCESS_KEY" \
    -H "x-amz-security-token: $AWS_SESSION_TOKEN"
```

The response holds a `data` array, with one list item per session, and two pagination cursors named `next_page` and `prev_page` for moving between pages of results.